Priya is building a Windows desktop app for online tutoring, and she wants to show a student's tile only once that student's picture is actually flowing. She also wants to tell apart a student who has video turned off from one who has no webcam at all.

The Zoom Video SDK for Windows answers both questions with one small struct, documented in the API reference of the partner-built Zoom plugin in the GitHub repository anthropics/knowledge-work-plugins:

```cpp
struct ZoomVideoSDKVideoStatus {
    bool isOn;      // true = video is transmitting
    bool hasSource; // true = camera is available
};
```

When `isOn == true`, video is transmitting and it is safe to subscribe to it. When `isOn == false`, Priya's code should unsubscribe or skip that user. When `hasSource == false`, the user has no camera. She reads the status from the user's raw data pipe with `pipe->getVideoStatus()`.